Higher accuracy in a Claude application generally follows when Claude can concentrate on a single subtask before moving on to another. The gain is a general tendency rather than a guarantee. The architecture that provides this focus is the workflow: a sequence of Claude calls, defined beforehand by the developer, that handles a known problem in small and specific pieces.